The fields of `workflow_run.created`, a Claude Managed Agents (beta) event, describe a workflow run that was just created. `workflow_run_id` identifies the run, `name` and `description` label it, and `phases` holds the phases declared for it. C# and Go capitalize the last three as `Name`, `Description` and `Phases`. The event appears on the session's stream when the agent has dynamic workflows turned on. A status event follows, with one exception: after an interrupt it might not.